On release day, a subtitle translation service sends Claude many requests at once from asynchronous Python code. The developer wants it to handle that concurrency better without rewriting the calls themselves.

One option is to change the HTTP backend of the Anthropic Python SDK. The default is `httpx2`, and `aiohttp` can be used instead for improved async performance. Install the extra first:

```bash
pip install "anthropic[aiohttp]"
```

Then pass `DefaultAioHttpClient()` as the `http_client` of `AsyncAnthropic`, opened with `async with`:

```python
import asyncio
from anthropic import AsyncAnthropic, DefaultAioHttpClient


async def main() -> None:
    async with AsyncAnthropic(http_client=DefaultAioHttpClient()) as client:
        message = await client.messages.create(
            max_tokens=1024,
            messages=[{"role": "user", "content": "Translate to French: Run!"}],
            model="claude-opus-5-6",
        )
        print(message.content)


asyncio.run(main())
```

Both names are imported from `anthropic`, and the `messages.create` call keeps its usual arguments.